When a new chat message arrives in a meeting, the Zoom Meeting SDK calls the app's listener with two arguments, a message object and a content string. The Zoom plugin's Windows example guards its handling with `if (chatMsg && content)`, so nothing is read when either pointer is null. The callback belongs to `IMeetingChatCtrlEvent` and is named `onChatMsgNotification`:

```cpp
// Called when a new chat message arrives
virtual void onChatMsgNotification(
    ZOOMSDK::IChatMsgInfo* chatMsg,
    const zchar_t* content
) override;
```